A release manager uses Claude to work with her team's GitHub repositories. It ran fine at her desk. After she moved from the office network to a hotel connection, leaving the app open, the GitHub tools began to fail.

She is using the built-in GitHub connector in Claude Desktop on 3P. That connector runs a server, and the server holds on to the proxy that the app resolved at the moment the server started. A later change of network does not update it, so the tools can fail once the device is somewhere else.

The fix is to quit Claude Desktop and open it again. If her IT team wants to see whether the connector received a proxy, `main.log` has a `[github-mcp] bundled server connected` line that lists `HTTPS_PROXY` under `envKeys` when one was handed over.